Claude Sonnet 5, an earlier member of the Sonnet line on Claude Platform, delivers near-Opus quality on coding and agentic work. Its vision is high-resolution (2576px), and its `effort` setting accepts `low`, `medium`, `high`, `xhigh` and `max`. The model has a new tokenizer, the component that turns text into tokens, under which identical text counts as about 30% more tokens than on Claude Sonnet 4.6. Claude Sonnet 5.5 uses that tokenizer as well.